**Organization webhook endpoints in the Claude API**

A webhook endpoint is an HTTPS URL that receives event deliveries. In the Claude API, such an endpoint can belong to a single workspace or to the organization itself. The beta operation List Organization Webhook Endpoints, `GET /v1/organizations/webhooks`, covers only the second kind. Endpoints owned by a workspace never appear in its results. Calls need the header `anthropic-beta: webhooks-2026-10-07`.

A successful response has four top-level fields. The `data` field holds an array of `BetaOrganizationWebhookEndpoint` objects, and the boolean `has_more` reports whether further endpoints follow the page in list order. The values `first_id` and `last_id` give the IDs at the two ends of `data`; both are optional and may be null.

Each `BetaOrganizationWebhookEndpoint` describes one destination:

- `id` identifies the endpoint.
- `url` is the HTTPS address that deliveries are sent to.
- `name` is a short label and `description` holds notes. Either one is an empty string if nobody supplied it.
- `created_at` and `updated_at` are RFC 3339 timestamps for creation and for the most recent change.
- `state` is `"enabled"` or `"disabled"`, which tells you whether deliveries are sent.
- `disabled_reason` explains an automatic disabling by Anthropic.
- `enabled_events` lists the event types delivered to the endpoint.

Two of these fields answer different questions about traffic. The `state` field decides whether anything is delivered, while `enabled_events` decides which kinds of event are delivered. Seven event types are possible, among them `external_key.failed`, `external_key.recovered` and `external_storage.failed`. An endpoint whose array contains `external_key.failed` but whose `state` is `"disabled"` is not sent deliveries.